**Controlling the biggest share of advisor spending**

Most of what an advisor model costs comes from the output it generates, and the token limit at the top of a Claude Messages API request does not restrain that output. The bound has to go on the beta advisor tool's own entry in `tools`:

```json
{"type": "advisor_20260301", "name": "advisor", "model": "claude-opus-5-6", "max_tokens": 2048}
```

This tool-level `max_tokens` covers thinking and text together and applies to every advisor call. It is a Messages API option; the `advisor` setting in a Managed Agents `multiagent` block does not offer it.